**Q: With dynamic workflows in Claude Managed Agents, the program the agent writes runs on the server in the background, right?**

That's correct. Dynamic workflows, which Anthropic announced in beta for Claude Managed Agents on October 9, 2026, have the agent write a program that sends out many agents in phases and merges their results. The server is what executes that program, and it does so in the background. One such execution is called a workflow run. So the division of labor is that the agent authors the program and the server carries it out as a workflow run.